**Replacing a catch-all AWS policy with a narrow one**

While prototyping, Elena attached a sweeping permissions policy to the AWS role her GitHub workflow uses to call Claude. Her teammate wants it trimmed to what the job requires before the change is merged.

The IAM role that Claude Code GitHub Actions uses for Amazon Bedrock is meant to carry a scoped invocation policy. That policy grants four Bedrock actions:

```text
bedrock:InvokeModel
bedrock:InvokeModelWithResponseStream
bedrock:ListInferenceProfiles
bedrock:GetInferenceProfile
```

It also grants two `aws-marketplace` subscription actions, so the four Bedrock actions are not the entire policy. The full policy is given in the IAM configuration instructions for Claude Code on Amazon Bedrock.

Elena removes the broad policy and attaches the scoped one to the role, which is the role trusted as a web identity by the GitHub OpenID Connect (OIDC) identity provider in her AWS account.